Medkit, the gamified clinic simulator that Bedirhan Keskin built for medical residents or junior doctors, had pilots lined up when Anthropic profiled the Built with Opus 4.7 hackathon winners on June 15, 2026. According to that article, three medical faculties and a pharma company were set to start running pilots in the coming weeks. All of these organizations are based in Istanbul.